**Assistant turn in a Claude API tool loop**

An assistant turn, for thinking with tool use in the Claude API, covers an entire tool loop, whether that loop takes two requests or many more. A tool loop is the exchange in which Claude calls a tool, the application runs it, and the result goes back in a user message. That user message continues the existing turn. Only Claude's full response brings the turn to an end. This holds on the models that support thinking with tool use, such as Claude Opus 5.5 and Claude Sonnet 5.5.